Four typeface families are compiling at a type foundry, each started by Claude. One build breaks, and its error text says nothing about which family it belongs to.

Async tools on the Messages API deliver each outcome as a second `tool_result` with the same `tool_use_id` as the earlier `status: "running"` result. In Anthropic's Python loop, a success carries the output as `content` and has no `status` field. A call whose `future.exception()` is set gets `"status": "failed"`. To name the work, the loop keeps a second dict, `packages`, beside its dict of futures, also keyed by `tool_use` id:

```python
package = packages.pop(tool_use_id)
error = future.exception()
if error is None:
    result = {"type": "tool_result", "tool_use_id": tool_use_id, "content": future.result()}
else:
    result = {"type": "tool_result", "tool_use_id": tool_use_id,
              "content": f"{package}: {type(error).__name__}: {error}", "status": "failed"}
```

The foundry would store the family name in that dict. The same label serves results for calls that the application stops.